So that a marketing report's executive summary can be forwarded to leadership, it is kept concise. Granular data goes into a "detailed appendix", which is included when the user has supplied a lot of metrics. Data appears in tables, with key numbers and trends in bold. Claude receives these output instructions from the performance-report skill in Anthropic's Marketing plugin.